Question 6 of the founder interview in the launch-your-agent skill, a Claude Code skill in Anthropic's GitHub repository anthropics/launch-your-agent, asks "What must it never do?" Two boundaries are set as quiet defaults rather than discussed. The first is the iteration bound, the Outcome's `max_iterations` (default 3), which is the built-in stop condition; the Outcome is the Claude Managed Agents primitive defining what "done" looks like. The second is behavioral never-dos, such as "never contact anyone", which become lines in the agent's `system` prompt. Claude is told to mention once that a run costs cents and to include no spend-limit step.